**My `claude rm` output says `worktree has commits that are not pushed anywhere`, but a teammate's Claude Code prints something different for the same problem. Are these different errors?**

Both come from the same refusal: the background session's worktree holds commits that Claude Code can't confirm are saved elsewhere. The layout changed in v2.1.268.

Before v2.1.268, `claude rm` put the unpushed-commit summary on the `kept` line itself. When it couldn't summarize the commits, the `kept` line read `worktree has commits that are not pushed anywhere` where the summary would have been.

From v2.1.268, the `kept` line gives the worktree's path and the summary sits on a separate detail line. When no summary is possible, that detail line reads `The worktree has unpushed commits`.